An answer like "standard materiality thresholds" contains no figure, and a practice profile has value only when its thresholds are real ones. During setup of Anthropic's corporate-legal plugin, Claude is therefore directed to follow up on a vague reply by asking for the numbers behind it, and not to record a generic placeholder in the config. This rule is one of the failure modes set out in the plugin's cold-start-interview skill, found in the claude-for-legal GitHub repository.